Show scripts for a planetarium come from a tool with a model picker holding twelve entries, all tested on the Claude API with automatic backup for declined prompts. The tool is moving to Amazon Bedrock (bedrock-runtime), and the developer needs to know which entries keep that backup.

Eleven of them do. The automatic backup is client-side fallback, beta SDK middleware that retries a refused Messages API request on the next model in a list. Amazon Bedrock (bedrock-runtime) supports it for Claude Fable 5.2, Mythos 5.2, Fable 5.1, Mythos 5.1, Fable 5, Opus 5.6, Opus 5.5, Opus 5, Sonnet 5.6, Sonnet 5.5, and Haiku 5.5.

The single difference from the Claude API's list is Claude Mythos 5, which isn't listed for this platform. The developer drops or flags that entry in the picker. Claude Mythos 5.2 and Claude Mythos 5.1 remain supported there.